**Worked example: matching an advisor's requests to Nevis tools**

An advisor wants to tidy up tasks and record a meeting from inside a Claude conversation. The Nevis MCP connector, which links Claude to the Nevis wealth management platform through named tools, is meant for this. Its marketplace listing says a connected user can ask Claude to look up clients, review and update tasks, and capture notes without leaving the conversation. The advisor needs an active Nevis account first.

Each request below is paired with the tool whose name fits it.

1. "Show me my tasks, then open the first one." The names that fit are `nevis_list_tasks` and `nevis_get_task`.
2. "Change that task, add a follow-up task and remove the duplicate." These correspond to `nevis_update_task`, `nevis_create_task` and `nevis_delete_task`, which complete the five task tools.
3. "Save a note about today's meeting." The fit is `nevis_create_note`. Finding and reading it later points to `nevis_list_notes` and `nevis_get_note`, while `nevis_update_note` and `nevis_delete_note` cover editing and removal.
4. "Leave a comment on the follow-up task and another on the note." Two different tools apply, because comment creation is split by record type: `nevis_create_task_comment` for the task and `nevis_create_note_comment` for the note.
5. "Reword the first comment and remove the second." The tool list has one name for each action, `nevis_update_comment` and `nevis_delete_comment`, and neither name mentions tasks or notes.

Together the five steps name all five task tools, all five note tools and all four comment tools.